**The execution environment for advanced file analysis (Claude Desktop on 3P)**

Advanced file analysis in Chat runs code in the same isolated local virtual machine (VM) that tasks use in Claude Desktop on third-party (3P). Its environment is intentionally narrower than a task's sandbox, and each command runs independently. For Chat, the VM starts only on the first analysis call, or at the start of a turn that has files attached.